# Decision guide: does this change affect your self-hosted Claude Managed Agents upgrade?

Many changes on the way to self-hosted Claude Managed Agents 0.20.0 depend on both your starting release and your setup. Your release number is in the name of the archive you installed from. With it in hand, work through four questions.

**Do you run 0.17.0 or earlier, with coordinators and subagents that share a skill?**
If so, compare how each one writes that skill's version. Any difference prevents sessions from starting after the upgrade, and `latest` is not treated as equal to the newest number. Settle on one value, then point the coordinator to the updated subagents.

**Do you run 0.16.0 or earlier on Kubernetes, with sessions that were deleted or lost in a restore?**
Their `/workspace` volumes can be permanently deleted by the upgrade. If you want any of those files, copy them while the old release still runs.

**Do you run 0.16.0 or earlier, with a very large session?**
Estimate its size from about 140 MB per 10,000 turns. When a session has hundreds of megabytes of events, set `limits.max_event_read_bytes` beyond that size and add server memory. Skipping this can end the session permanently.

**Do you run 0.16.0 or earlier, with `claude-opus-4-6` or `claude-opus-4-7` on Amazon Bedrock or behind a model gateway?**
Find out whether that path refuses or throttles requests for 128,000 output tokens. If it does, give those models this value under `models.settings`:

```yaml
max_tokens: 64000
```

If those requests go through normally, this setting isn't needed.